The private room is reserved, the karaoke lounge's database shows it, and now the developer has to report the outcome so Claude can confirm with the guest. What exactly goes into that second request?

Ring 1 of the Claude Platform tutorial "Build a tool-using agent" answers with a three-entry `messages` array in Python. First comes the user's original message, unchanged. Second is Claude's earlier reply, passed whole as `response.content` under the `assistant` role. Third is a `user` message containing a `tool_result` block, which carries the function's output and the `id` of the `tool_use` block (Claude's call) that it answers.

```python
messages = [
    {"role": "user", "content": "Book a room Friday, April 3, 2026 from 8pm to 10pm."},
    {"role": "assistant", "content": response.content},
    {
        "role": "user",
        "content": [
            {
                "type": "tool_result",
                "tool_use_id": tool_use.id,
                "content": json.dumps(result),
            }
        ],
    },
]
```